**Adding guardrails, audit logs or injected context to a Claude Agent SDK agent**

To block a dangerous operation, enforce a guardrail, keep an audit log or inject context in an agent built with the Claude Agent SDK for Python, write a hook. The SDK fires hooks on fixed events such as `PreToolUse` and `PostToolUse`, so they run without the model choosing to invoke them. If the need is different and the agent simply lacks an ability, such as looking up a company's financials, give it a tool, which appears in the model's tool list for the model to call.